Clearing chat history empties the browser's copy and nothing more: the messages and attached files held by Anthropic remain. This distinction matters in Claude for Outlook for anyone signed in with a Claude account on a direct connection to Anthropic. In that setup, the Outlook add-in transmits each conversation to Anthropic together with the mailbox and calendar content that Claude has read and the files that the user has attached.